Tools from a remote MCP server get no special triggering rules on the Claude API. A remote MCP server is a third-party server that offers services and tools through the MCP protocol, and triggering behavior means when Claude uses a tool. After the server has been connected through the MCP connector, its tools follow the same triggering behavior as any other tool available to Claude.